**Four mistaken assumptions about Okta federation with the Claude API**

Workload Identity Federation (WIF) lets an Okta service app exchange a signed JWT for a short-lived Anthropic access token, subject to a federation rule that states which tokens are accepted. Developers arriving from other setups often bring these assumptions with them.

**"The token will already be on the machine."** That holds for the platform-native providers AWS, Google Cloud and Kubernetes, which expose a token through a projected file or local metadata endpoint. Okta does not do this. The workload calls Okta's token endpoint for a JWT and passes the result to the Anthropic SDK as the identity token.

**"Registering our authorization server as the issuer identifies our app."** The issuer is shared by all service apps under that Okta authorization server. If the rule omits `subject_prefix`, it matches each of them, and any team that can register a service app on the server could obtain a federated Anthropic token.

**"Pinning the audience takes care of that."** Matching `audience` against the value configured on the authorization server makes Anthropic reject tokens issued for a different audience. It answers who the token was meant for. Because the audience is set on the server, picking out one app is the job of `subject_prefix`, set to that app's Client ID.

**"The error body will explain a denial."** A failed exchange can return a `401` `authentication_error` with only the message `Authentication failed`. To learn why it was denied, open the authentication history page in the Claude Console: `https://platform.claude.com/keys/workload-identity?tab=history`.